A developer building on Vertex AI or Amazon Bedrock in mid-2024 was included in two Anthropic releases together with developers on the Claude API. The first, dated May 30, 2024, moved a feature out of beta on all three platforms, and that feature was tool use. The second, dated June 20, 2024, brought a model to all three, and that model was Claude Sonnet 3.5.